Which session is meant, and what name a user shows in it, are both values that a macOS Zoom Video SDK app supplies at runtime. The display name comes from the application user profile and goes in `VIDEO_SDK_USER_NAME`. The session/topic identifier is produced by the app's own workflow and goes in `VIDEO_SDK_SESSION_NAME`. Both names are given by the macOS environment variables reference in the Video SDK skill of the partner-built Zoom plugin (GitHub repository anthropics/knowledge-work-plugins), which labels them "Runtime" where the other three variables are required.